The OAuth client secret of a Model Context Protocol (MCP) server, which you provide to Claude Code with the `--client-secret` flag when adding the server, is stored securely in your system keychain (macOS) or in a credentials file. It isn't written to your config. Claude Code uses this stored copy when you later sign in to the server.